**Extra fields and a changed shape in an agent response**

Seeing `{"type": "high"}` where the request said `"high"`, along with fields that were never sent, is expected behavior after creating or updating an agent in Claude Managed Agents. The response presents the effort level in object form even when it arrived as a string, and it supplies defaults for anything left out of the model settings. Code that parses the response should read the level from the `type` key of `effort` inside `model`.